**Can I send tags for a TestDino manual run as one comma-separated string?**

No. In create and update payloads for TestDino's manual-run tools, `tags` must be a JSON array, and the same requirement applies to `linkedIssues`. The testdino-manual-runs skill in the TestDino plugin lists this rule among its important details and words it as a requirement: the two fields "must be JSON arrays".

Keep it in mind when creating a manual execution run with `create_manual_run` or changing a run's metadata with `update_manual_run`. Several tags or several linked issues go in as separate elements of an array, not joined into a single string.